# How to upload a new Plugin version with cURL (Claude Plugins API)

The Create Plugin Version endpoint of the Claude API adds a version to a Plugin that your organization owns. It is part of the Plugins API, which is available only to Claude Enterprise organizations. Claude Platform (Claude Console) organizations cannot use it, and neither can organizations with HIPAA readiness enabled.

**1. Get the right key.** The credential must be an Admin API key with the `write:plugins` scope. Store it in `ANTHROPIC_API_KEY` and send it as a bearer token in the `Authorization` header.

**2. Set the Plugin ID.** Put the ID of the target Plugin in `PLUGIN_ID`. The Plugin must be in a `manual` marketplace, because a Plugin synchronized from a repository gets its versions from that repository.

**3. Send the request.**

```bash
curl https://api.anthropic.com/v1/organizations/plugins/$PLUGIN_ID/versions \
    -H 'Content-Type: multipart/form-data' \
    -H 'anthropic-version: 2026-10-21' \
    -H "Authorization: Bearer $ANTHROPIC_API_KEY" \
    -F 'files[]=@/path/to/file'
```

This command carries `anthropic-version: 2026-10-21` and leaves out `anthropic-beta`. The endpoint accepts `anthropic-beta: ce-plugins-2026-09-01` without requiring it, but any request that omits the beta header has to send `anthropic-version`.

**4. Check the form field.** The body is `multipart/form-data`, and `-F 'files[]=@/path/to/file'` attaches a file. Keep the square brackets, since the endpoint does not read a part named plain `files`. You can send one part per file, with each part's filename set to the file's path within the Plugin, or a single `.zip` or `.plugin` archive that holds everything. Either way, the upload must include the manifest, `.claude-plugin/plugin.json`, and the manifest's `name` must equal the Plugin's `name`.